`sandboxclaims` is the Kubernetes resource to list when copying sessions' `/workspace` files out of self-hosted Claude Managed Agents; on Google Kubernetes Engine (GKE), write `sandboxes` instead. Put the environment's namespace after `-n`. The output shows each sandbox with its session (label `anthropic.com/session-id`) and creation time. Set `$SANDBOX` from the `SANDBOX` column, or `NAME` on GKE, then copy the files:

```bash
kubectl -n cma get sandboxclaims -o 'custom-columns=NAME:.metadata.name,SESSION:.metadata.labels.anthropic\.com/session-id,SANDBOX:.status.sandbox.name,CREATED:.metadata.creationTimestamp'

SANDBOX=<sandbox-name>
kubectl -n cma exec "$SANDBOX" -c worker -- tar -C /workspace -cf - . > "$SANDBOX.tar"
```